**Finding the Bundle behind a credential or rule event**

To learn which Claude Tag Bundle an added credential, a changed domain entry or an attachment belongs to, read one field. Apart from some replaced secrets, every Claude Tag `ccr_agent_proxy_` event in the Activity Feed carries the Bundle's `id`, and the field is called `profile_id`. The Claude Tag API, still a beta, serves Claude Enterprise organizations only.